# Code review: a Python error handler for the Claude Tag API

The function under review decides what a client of the Claude Tag API (beta, Claude Enterprise only) does after a failed request.

```python
def next_step(status, body):
    if status in (400, 409, 503):
        return "resend now"
    return "fail"
```

**Comment 1: `body` is never read.** Errors use the standard Claude API shape, and a status with several causes can come with `error.details.error_code`. Check for that code first, and fall back to the status when it's absent.

**Comment 2: resending doesn't fix a `400`.** With no code, it means invalid input or an operation that doesn't apply to this channel, workspace, Claude Tag Bundle or organization. An unknown field in a plugins request is one example, as is an added plugin entry that isn't a plugin ID. Surface the message so that someone corrects what it names.

**Comment 3: read before resending after a `409`.** Without a code, it signals that something else changed or removed the resource while the request ran. Resend only if the change is still wanted. A competing change that finishes between your read and your write won't trigger a `409`.

**Comment 4: two `409` cases may have changed something.** A setup request that returns `slack_channel_set_up_settings_conflict` might have set the channel up. A reply mode change on a channel shared across Enterprise Grid workspaces might have applied, so read the channel. Otherwise the API made none of the requested changes.

**Comment 5: `500` is missing, and so is backoff.** Treat `500` like `503`: resend the unchanged request with exponential backoff and limited retries. Exempt requests that create a Bundle or that are for a Bundle's repositories or plugins.